Two things keep thread-level costs from adding up to the session total in Claude Managed Agents (beta). First, each thread's figures are rounded on their own. Second, the cost of the session's running time is excluded from them. A thread's `usage` still reports `list_cost` and `active_seconds`, which show that thread's share of the work, but a report that totals them across a multiagent session won't match exactly. For the authoritative cost, read `list_cost` from the session's own `usage`.